Dividing by a million (`value / 1e6`) turns the raw US dollar amounts that `edgartools` statements typically contain into millions, and a report should show them that way with a label. Every number should also be traceable to its filing by form, fiscal period and filing date. Where XBRL data lacks a figure or leaves it ambiguous, the agent reports that fact and does not estimate. Anthropic's Research Desk workshop sets these reporting rules in its `edgartools-sec-data` skill.